`claudeInChromeDefaultEnabled` set to `false` does two things in Claude Code: interactive CLI sessions start with Chrome integration off, and Claude Code stops offering to set the integration up. Leaving the key unset is different, because the integration is off but the offer can still appear. With `false` in place, you can still pass `--chrome` to turn Chrome integration on for one interactive session. The key lives in `~/.claude.json`.

```json
{
  "claudeInChromeDefaultEnabled": false
}
```